**Handover note for a colleague returning after the Claude API upgrade**

While you were away, our repositories moved to the Anthropic SDK and CLI releases for API version `2026-10-21`. Here is what will look different.

Your shell alias for `ant` passes the key with `--api-key`, and `ant` 2.0.0 rejects that with `flag provided but not defined`. The same goes for `--auth-token`. They had been deprecated with a warning since v1.27.0, because shell history and process listings reveal command-line values. Use this instead:

```bash
export ANTHROPIC_API_KEY="$KEY"
ant models list
```

The output of `ant auth status` now says `ANTHROPIC_API_KEY` and `ANTHROPIC_AUTH_TOKEN` without the `--api-key /` and `--auth-token /` prefixes. So do the first-run prompt of `ant apply` and the note about multiple authentication sources.

Install Go 1.25 or newer before building the Go service, as the new Go SDK requires it. We deleted our references to `vertex.DefaultVersion` and `bedrock.DefaultVersion`, which the SDK removed.

In the Java service, on SDK v3, backend credentials arrive wrapped:

```java
Optional<String> apiKey = backend.apiKey();
if (apiKey.isPresent()) {}
```

That applies to `apiKey()` and `authToken()` on `AnthropicBackend`, to `apiKey()` and `awsCredentialsProvider()` on `BedrockBackend`, and to `FoundryBackend.resource()`, formerly `getResource()`. Our `AwsBackend` and `BedrockMantleBackend` calls to `apiKey()` were left alone, since they already handled an `Optional<String>`.

The C# tool, on SDK v13, checks which variant a union class such as `ContentBlock` or `RawMessageStreamEvent` holds through an enum, because `Type` went from `JsonElement` to `ApiEnum<string, T>`:

```csharp
if (block.Type.Value() == ContentBlockType.ToolUse) { }
```

This replaces `block.Type.GetString() == "tool_use"`. Call `block.Type.Raw()` for the string, including one this SDK version has no member for.